**Got a full IAM policy for Claude Platform on AWS with batches off and normal inference on? We sign with SigV4.**

This one does it:

```json
{
  "Version": "2012-10-17",
  "Statement": [
    {
      "Effect": "Allow",
      "Action": [
        "aws-external-anthropic:CreateInference",
        "aws-external-anthropic:CountTokens",
        "aws-external-anthropic:GetModel",
        "aws-external-anthropic:ListModels",
        "aws-external-anthropic:GetWorkspace"
      ],
      "Resource": "arn:aws:aws-external-anthropic:*:*:workspace/*"
    },
    {
      "Effect": "Allow",
      "Action": ["aws-external-anthropic:ListWorkspaces", "sts:TagGetWebIdentityToken"],
      "Resource": "*"
    },
    {
      "Effect": "Allow",
      "Action": "sts:GetWebIdentityToken",
      "Resource": "*",
      "Condition": {
        "ForAnyValue:StringEquals": {
          "sts:IdentityTokenAudience": [
            "https://api.anthropic.com",
            "https://platform.claude.com"
          ]
        },
        "StringEquals": {
          "aws:CalledViaLast": "aws-external-anthropic.amazonaws.com"
        }
      }
    },
    {
      "Effect": "Deny",
      "Action": [
        "aws-external-anthropic:CreateBatchInference",
        "aws-external-anthropic:GetBatchInference",
        "aws-external-anthropic:ListBatchInferences"
      ],
      "Resource": "*"
    }
  ]
}
```

The first statement grants real-time inference, token counting, and model and workspace lookups on workspace ARNs. The next two cover the account-scoped `ListWorkspaces` action and the two STS actions that every caller needs. The final statement denies creating, reading and listing batches. The policy assumes SigV4; a principal that uses an API key also needs `aws-external-anthropic:CallWithBearerToken` beside `ListWorkspaces`.